**Q: We have a bunch of Workspaces in the Claude Console and I've lost track of which ones still have zero retention. Where do I look?**

Check each one from the **Workspaces** page at platform.claude.com/settings/workspaces. Find the Workspace you're curious about, click the menu button to its right, and select "Data retention." It shows one of two values: **Zero data retention** or **30 day retention**.

This lookup matters for Claude API organizations on zero data retention, where 30-day retention can be turned on Workspace by Workspace and the values can therefore differ. To change a value, an Admin, Owner, or Primary Owner uses a different page, **Data retention**, at platform.claude.com/settings/privacy.